Brewers using a homebrew advice app watch Claude's suggestions scroll in live, and the developer also wants one complete JSON record of each reply for a history view. So far she has been saving raw events from `client.messages.create(..., stream=True)` and trying to rebuild the reply herself, because that call never assembles a final message.

Switching to the `client.messages.stream(...)` helper in the Anthropic Python SDK removes that work. The helper accumulates the response. With the async client, `await stream.get_final_message()` inside the `async with` block returns the complete message, and its `to_json()` method gives the JSON form.

```python
import asyncio
from anthropic import AsyncAnthropic

client = AsyncAnthropic()


async def main() -> None:
    async with client.messages.stream(
        max_tokens=1024,
        messages=[{"role": "user", "content": "Why is my stout flat?"}],
        model="claude-opus-5-6",
    ) as stream:
        async for text in stream.text_stream:
            print(text, end="", flush=True)
        message = await stream.get_final_message()
        print(message.to_json())


asyncio.run(main())
```